Time to finish a task grows when extra model calls fall on its critical path. Anthropic's internal agentic-coding benchmark found about one or two such calls per task, each made to a frontier model, in configurations such as Claude Opus 5.5 doing the coding and asking Claude Fable 5.1 for guidance. Those calls are the consultations of an advisor pairing, and they are where that architecture's added latency comes from.